Pointing Claude Code at an LLM gateway or proxy with a custom `ANTHROPIC_BASE_URL` leaves its operational telemetry outside CMEK, the customer-managed encryption keys feature of Claude Platform. An organization with that setup can switch the telemetry off. The control is the environment variable `DISABLE_TELEMETRY`, which needs the value `1`.

```
DISABLE_TELEMETRY=1
```